`terraform import` works with the Anthropic Terraform provider's `anthropic_beta_workspace` resource, bringing an existing workspace under that resource's management. The command takes the resource address followed by the workspace ID:

```shell
terraform import anthropic_beta_workspace.example_beta_workspace '<workspace_id>'
```

Because `anthropic_beta_workspace` represents the same workspace that `anthropic_workspace` manages, with beta arguments such as `inference_data_privacy` added, a workspace should be managed with one of the two types, not both.